**Can I put Popcorn's assistant on hold for a while through Claude, and check on how it's doing?**

Popcorn's tool list in the Claude marketplace includes `pause_assistant` and `resume_assistant` for the Popcorn Assistant, which makes calls, screens spam and takes messages once your phone number is connected to Claude. For checking on the Assistant, the plugin has `get_assistant_status` and `get_assistant_stats`. Two further tools concern the account: `get_data_usage` and `list_numbers`. The listing gives these six tools by name, next to others for placing and reviewing calls, such as `place_call` and `get_transcript`.